A hotel group's review-analysis agent has a kill switch for its big parallel jobs. The switch clears the setting by writing `null`, yet new sessions keep launching those jobs.

The jobs are dynamic workflow runs in Claude Managed Agents (beta), controlled by the `workflows` member of the agent's `multiagent_20261001` block. Sending `null` in `agents.update()` puts a member back to its default, and the default for `workflows` is enabled. The kill switch therefore left the feature on.

An explicit disabled type turns it off:

```json
{
  "multiagent": {
    "type": "multiagent_20261001",
    "workflows": {"type": "disabled"}
  }
}
```

Workflows then stay off until another update turns them on. Sessions created before the update keep the setting they copied at creation.